**Knowing by sound when Claude Code needs you**

A finished reply from Claude, a new permission prompt, and the end of a long-running tool each trigger an audible alert when the Claude Code CLI is in screen reader mode, a feature of version 2.1.181 and newer. If those moments pass in silence, look in the terminal application's settings, since certain terminals leave their alert sound disabled by default. The sound and the setting to look for are called the terminal bell.